**Q: We're already on Claude Sonnet 5 with caching. Anything left for an automated search to find?**

Possibly nothing. Anthropic's second tau2-bench retail search with the Claude API skill's `hillclimb` command, on September 6, 2026, started from that setup at default effort: 79.5% passed at $0.062 USD per task on 57 held-out tasks. A change had to clear a quality floor of 45 of 57 (78.9%) and a 15% cost gate. Effort at `low`, two prompt edits, and both together each scored 77.2% and saved only 10% to 14%, missing both bars. An accuracy-focused prompt edit fell from 79.8% to 73.7% on fresh runs and was reverted. The search kept no change, after about 19 evaluation runs and $120 USD. Your own workload may differ.